**Q: My skill has inline `!` shell commands. In Claude Code's auto mode, the classifier decides whether those run, right?**

That described the earlier behavior. Claude Code 2.1.271 (September 14, 2026) changed auto mode so that the inline `!` shell commands in a skill or a slash command followed default-mode permission rules instead of going to the classifier, the component that reviews actions in auto mode.

After the change, your permission rules were what determined the outcome for such a command whenever a rule covered it. For the remaining case, where no rule decided the command, it ran as a reviewed tool call. If a skill's inline command behaves differently than you expected on 2.1.271, check your permission rules first.